**Q: Where does the clinical-trial-protocol-skill keep its working data, and what are the JSON files for?**

All analysis data from the clinical-trial-protocol-skill (in Anthropic's anthropics/healthcare repository) is stored in a `waypoints/` directory as JSON or markdown files. There are four JSON files:

- `intervention_metadata.json` holds the intervention info, status and initial context.
- `01_clinical_research_summary.json` holds similar trials, FDA guidance and recommendations.
- `02_protocol_metadata.json` holds the protocol metadata.
- `02_sample_size_calculation.json` holds the statistical sample size calculation.

The markdown files in the same directory contain the protocol text itself, both the sections written step by step and the complete draft.